**Moving existing messaging infrastructure to Knock**

Migrations to Knock from Braze, Courier, Customer.io, Iterable, SendGrid or custom notification code have a dedicated skill in the Knock plugin, which is listed in the Claude plugin marketplace on claude.com. It works by investigating a codebase's current messaging infrastructure, and it produces a recommendation for how that infrastructure maps to Knock. A team that sends messages through SendGrid, for example, fits the stated use of this skill, named knock-migrate-to-knock.